A veterinary clinic manager wants small symbols beside each service on her open-house slides and asks how Claude would get them into the file.

Anthropic's `pptx` skill, in the anthropics/skills repository, uses three steps. An icon from the `react-icons` package is rendered to SVG with `ReactDOMServer.renderToStaticMarkup`. The SVG is then rasterized with the `sharp` library at 256px or more. The resulting image buffer, `buf`, is inserted with the `pptxgenjs` call `addImage` as base64 data:

```js
addImage({ data: "image/png;base64," + buf.toString("base64") })
```

The `image/png;base64,` prefix on the data string is required. The skill says that `react-icons`, `react`, `react-dom` and `sharp` are preinstalled in its environment, and that `npm install react-icons react react-dom sharp` should be run only if a require fails.